**Q: When Clinical Trial Forecast searches outside, what may go into the queries? Can it name the drug?**

Usually it can. The Clinical Trial Forecast skill, in Anthropic's anthropics/life-sciences repository, treats the trial being forecast and its drug as public, so sub-agents may name them freely. The exception is when `asset.public` in `project.json` is false, and then the sub-agent follows the confidentiality rule stated in its prompt.

A separate rule covers the person's background material, kept in `intake/`. Because a search query is text sent outside, the skill tells sub-agents never to put anything from that folder into a query or a fetched URL, whatever step they are working on.